**Where writes go in a memory store**

Adding, changing or deleting content in a Claude Managed Agents (beta) memory store is done on memories. The calls sit at `memory_stores.memories` and are `create`, `update` and `delete`, with `retrieve` and `list` for reading. Versions are handled differently: a program may list them, retrieve one or redact one, but it cannot create or update a version by a direct call. Those three operations belong to `client.beta.memory_stores.memory_versions`, which the Go SDK names `MemoryStores.MemoryVersions`.